# The `anthropic_beta_bedrock_memory_store` data source

The Anthropic Terraform provider, developed in the GitHub repository anthropics/terraform-provider-anthropic, manages an Anthropic organization and its Claude Managed Agents resources as code. The provider is in public beta, and later development may bring breaking changes that require updates to a configuration. One of its data sources is `anthropic_beta_bedrock_memory_store`, which retrieves a `memory_store` on Amazon Bedrock. A `memory_store` is a named container for agent memories, and it is attached to a session via `resources[]`.

## Arguments

The schema has two arguments, one required and one optional.

The required argument is `memory_store_id`, a String holding the ID of the store to retrieve. These IDs take the form `memstore_...`.

The optional argument is `betas`, a List of String. Its values are sent in the `anthropic-beta` header. They do not replace anything: `managed-agents-2026-04-01` is always sent, the provider's own `betas` are sent too, and the values set on the data source are added to both.

## Read-only attributes

Everything else in the top-level schema is read-only. There are ten such attributes:

- `archived_at`
- `backend`
- `created_at`
- `created_by`
- `description`
- `id`
- `metadata`
- `name`
- `resource_arn`
- `updated_at`

Among these, `id` carries the same memory store ID as `memory_store_id`. Two of the ten, `backend` and `created_by`, are nested attributes with schemas of their own. The `metadata` attribute is a Map of String, and the remaining seven are Strings.